One small piece of a method must differ between newer and older runtimes, and the maintainer editing it in anthropics/anthropic-sdk-csharp, the official C# SDK for the Claude API, is unsure which compile-time switch to use and how much code to put inside it.

The repository's CLAUDE.md sets the convention for target-framework (TFM) splits: `#if NET` / `#if !NET`, wrapped around just the fragment that differs.

```csharp
#if NET
// only the fragment that differs
#endif
#if !NET
// its counterpart for the other targets
#endif
```

He had considered one of the `*_OR_GREATER` symbols. The guide warns that these are easy to misjudge, so he should check which targets define a symbol before relying on one.